**Matching known good values instead of known bad ones**

A Python check that tests for the favorable values stays correct when the Claude Compliance API Security posture endpoint returns something new:

```python
def is_passed(control):
    return control["rating"] == "passed"

def in_effect(attestation):
    return attestation["state"] in ("in_force", None)
```

Anything unfamiliar falls on the cautious side: a new rating is not Passed, and a new attestation state is not in effect. Because the first function ignores `status`, a control with a newly added `status` is counted by its `rating`, which is the intended handling.